**Briefing: cache diagnostics in the Claude API**

On May 13, 2026, Anthropic announced cache diagnostics, a public beta feature of the Claude API. Its changelog entry carried the headline "Cache diagnostics tells you why a prompt cache missed" and listed the account type as API.

The feature concerns the prompt cache, which lets the API reuse prompt content from an earlier request. A cache miss happens when a request misses that cache. Cache diagnostics lets a developer ask why a miss occurred, and it answers by reporting where the prompt diverged from the previous turn.

Two pieces of information come back. The first is a value named `cache_miss_reason`, which shows which of four things changed since the previous turn:

- the model
- the system prompt
- the tools
- the messages

The second is a count of how many tokens, the units in which prompt text is measured, missed the cache.

These two reports answer separate questions. The `cache_miss_reason` value identifies the kind of change behind the miss, while the token count gives the size of the miss. Anthropic presents the count as especially relevant to long prompts, saying that it is reported "so finding the cause in a long prompt isn't guesswork." The company summarized the whole feature in similar terms, describing a beta that reports where a prompt diverged "so a cache miss is no longer a guess." At the time of the May 13, 2026 announcement, cache diagnostics was in public beta.